A product manager for a recipe app notices that ingredient quantities round incorrectly when a recipe is doubled. Every developer is busy with a release, and she would like the bug turned into a proposed code change without pulling anyone away. Cosmos by Harness, a software factory platform whose agents are powered by Claude, lists a capability called "Ticket to pull request" for this case. There are two ways to begin: assign a ticket or report a bug. From there, according to the product's Claude Marketplace listing, agents plan the change, write the code along with the tests, and open a pull request, which is a proposed change submitted for review. The manager's part is the bug report; planning, code, tests and the pull request come from the agents.